# How to get past the Step 2 check in the clinical-trial-protocol skill

Step 3 of clinical-trial-protocol, a Claude Code skill in Anthropic's anthropics/healthcare repository, writes Sections 6-7 of a study protocol. It runs only on top of a finished Step 2. Use these checks before starting it.

**1. Confirm the four required files.** They are waypoint files, the saved outputs of earlier steps: `waypoints/intervention_metadata.json`, `waypoints/01_clinical_research_summary.json`, `waypoints/02_protocol_foundation.md` and `waypoints/02_protocol_metadata.json`. The foundation file is Step 2's draft of Sections 1-5.

**2. Check the status.** The skill tells Claude to read `waypoints/02_protocol_metadata.json` and verify that `step_2_status` is "completed", and also that `waypoints/02_protocol_foundation.md` exists. When Step 2 is not completed, Claude is to show this error and exit:

```
Error: Step 2 must be completed before Step 3.
Step 2 status: [current status]

Please complete Step 2 first to generate protocol foundation (Sections 1-6).
```

The remedy is to finish Step 2 and then start Step 3 again.

**3. Check the template path.** Open `waypoints/intervention_metadata.json` and look for `protocol_template`, a field that comes from Step 2 and must be present. Its value is the path of the protocol template, which is either `assets/[name].md` or a path the user provided. Step 3 reads the file at that path, concentrating on Sections 6-7.

**4. Read `template_source` only as a record.** This field, in the same file, is `"directory"` or `"user_provided"`. It exists for logging and debugging only, so `protocol_template` is the field that tells Step 3 which file to open.